**Why split hook files need a build script in Claude Code**

Claude Code doesn't support file references inside a plugin's `hooks.json`. An entry like the following is therefore not resolved:

```json
"PreToolUse": ${file:./pre-tool-use.json}
```

A plugin that stores each event's hooks separately, in files such as `pre-tool-use.json`, `post-tool-use.json` and `stop.json`, must use a build script to merge them into `hooks.json`. The plugin-structure skill of the plugin-dev plugin in anthropics/claude-plugins-official attaches this warning to the layout it calls event-based organization.